An onboarding email for a user-interview synthesis tool tells early-stage companies, "Put the Claude credits you already have to work here." Many recipients got theirs from an investor perk or along with a Claude plan.

The line overpromises. The tool charges customers through Linked billing, a beta feature of Claude Platform OAuth, and certain credits can't pay for requests that an app bills this way. The monthly API credits that come with Claude Max, Ultra, and Team plans are among the promotional credits that are excluded. Credits from Anthropic's partner, VC, and startup programs aren't eligible either. What does pay is credit bought in the Claude Console for the billed organization, or that organization's invoiced billing. The email should name those two, because the Claude API can refuse a request with a 402 when nothing on the account can pay.